**AdWhispr Ads Tools Compared: Intelligence Versus Execution**

The AdWhispr Ads plugin, listed in the Claude marketplace, gives Claude both competitor ad intelligence and campaign execution. In practice, a user can research the live Facebook and TikTok ads of any brand, identify real competitors, and launch Google, TikTok, and Meta campaigns from chat. The table sorts its 24 listed tools by the subject that their names indicate.

| Subject | Tools |
|---|---|
| Competitors and brand research | `find_competitors`, `compare_brands`, `get_brand_ads`, `get_brand_stats`, `add_brand` |
| Briefs | `generate_brief` |
| The user's brand, products, and creatives | `get_my_brand`, `clear_my_brand`, `add_product`, `list_my_products`, `remove_product`, `list_my_creatives` |
| Ad accounts | `connect_ad_account`, `list_ad_accounts`, `get_account_performance` |
| Launching | `launch_campaign`, `launch_search_campaign`, `launch_pmax_campaign`, `launch_meta_ad`, `launch_tiktok_campaign` |
| Cloning | `clone_tiktok_ad`, `launch_cloned_ad` |
| Existing campaigns | `list_campaigns`, `pause_campaign` |

Twelve tools in the first three rows concern brands, products, creatives, and briefs. The other twelve concern ad accounts and campaigns.

The two sides also produce different results. On the intelligence side, one output is the competitive brief, which AdWhispr can generate for any brand and supply as a downloadable PDF. It reports a positioning verdict along with the brand's format mix, top hooks, longest-running winners, and longevity curve. On the execution side, the output is a campaign on Google, TikTok, or Meta.